`tool_use`, `pause_turn` and `compaction` are the `stop_reason` values that keep a manual agentic loop on the Claude API going, with `compaction` counting only if you set `pause_after_compaction`. Of the three, `tool_use` alone is the signal to run your tools. For each of these turns, append the full `response.content`, which preserves the `tool_use` blocks; in Python:

```python
messages.append({"role": "assistant", "content": response.content})
```

Every `tool_result` you send back carries the `tool_use_id` of the call it answers. A loop for async tools differs: it doesn't stop at `end_turn` while a call is running.